Nadia runs the help desk at a regional logistics firm. Several dispatchers in one office report that the Claude side panel in Outlook will not start, and their screenshots all show the same line: "Claude couldn't load Office's add-in library".

In Claude for Outlook, the add-in that brings Claude into the Outlook inbox and calendar, this message points at the network. The network may be blocking the following address:

```
appsforoffice.microsoft.com
```

The fix has two parts. An IT administrator, here Nadia or whoever manages the network rules, allows that address. Each affected person then reopens the Claude pane. An ordinary user who sees this message should ask their IT administrator to allow the address. If the pane is simply blank with no message, the next thing to check is whether the Outlook version is supported.